The deferred tool use round trip already existed in the TypeScript SDK when version 0.1.74 of the Claude Agent SDK for Python caught up with it. Two additions made up the Python support. On the result side, `ResultMessage` gained a `deferred_tool_use` field carrying a new dataclass, `DeferredToolUse`. On the hook side, the `permissionDecision` field of `PreToolUseHookSpecificOutput` began to accept the decision `"defer"`.